**Our support agents keep asking if they can mark things up on the shared screen during a Zoom cobrowse session. Is that possible, and how would I switch it on?**

Yes. The Zoom Cobrowse SDK calls this capability annotations, and it lets agents draw and highlight on the shared screen. According to the Cobrowse SDK features reference in the partner-built Zoom plugin for Claude, you enable it through the options object given to `new ZoomCobrowse({ ... })`. Add a `features` object with `annotations` set to `true`, next to the `sdkKey` and `token` options:

```javascript
const cobrowse = new ZoomCobrowse({
  sdkKey: SDK_KEY,
  token: token,
  features: {
    annotations: true
  }
});
```

Note the nesting: `annotations` sits inside `features`, while `sdkKey` and `token` are at the top level.